**Do I need to log session creators myself?**

*I was about to add a database table recording which engineer launched each Claude Managed Agents session. Does the platform already have that somewhere?*

It does. Open the Sessions page in the Claude Console at `platform.claude.com/sessions` and look at the **Created by** column, which shows who started each Managed Agents session.

The same list covers every session in the workspace and also gives each one's status, agent, token usage, cost and creation time, so you can match a creator to a particular run without writing code. Selecting a row opens the session viewer, which is in beta and accessible only to Developers and Admins.